**How does the code block in a Claude Code mod know which language to highlight, and how do I get line numbers?**

The `Code` element, which a Claude Code mod uses to draw source text in syntax colors, gives you two ways to set the language. Name it directly with `language`, or pass a `path` and Claude Code infers the language from it. For numbering, set `startLine`, and the lines count up from that number:

```javascript
Code({
  language: 'javascript',
  startLine: 1,
  source: "const name = 'mods'\nconsole.log('hello ' + name)",
})
```

A terminal pane draws this as two numbered lines of JavaScript, in colors taken from the user's theme. The VS Code extension is the exception: it shows `source` as plain text, without colors or line numbers.